# Lab exercise: capture a compaction and read what `prefix_diff.py` checks

**Goal.** See how the `prefix_diff.py` script, which compares captured Claude API requests, examines on-demand compaction (beta `compact-2026-09-04`) on a model with preserved thinking, where replayed `thinking` blocks must verify against the earlier conversation.

**Setup.** Log three request bodies: a normal request whose history holds thinking that will be kept, the compaction request, and the request that adopts the returned `compaction` block. Send the block as an `assistant` message of its own, because the script checks kept turns in that form only. It lines them up with the earlier request by finding a kept thinking block present in both.

**Part 1: leave out the compaction request, then add it.** With that request in the capture, three more comparisons become possible: its `system` and `tools` against the conversation's, the adopting request's `system` and `tools` against it, and the dropped range against the messages it carried.

**Part 2: reword `system` on the adopting request.** The second comparison covers this case. A change to `system` or `tools` while turns are kept can invalidate their thinking and has no other effect. An unreferenced `defer_loading: true` tool is the exception. To avoid the loss, compact the whole conversation with no turns kept and make the change on the following request.

**Part 3: discussion.** Suppose a cleanup job trims an old tool result after the compaction request is sent and before adoption. Explain why this is unsafe although the message is about to be dropped. Answer: the kept turns are checked against the summarized messages as they were when the compaction request was sent, so those messages must stay untouched.